**Q: I turned on Block automatic updates in Claude for Government, but Claude Desktop on our Linux machines still moved to a new version. Isn't that setting supposed to freeze it?**

Not on Linux, where Claude Desktop doesn't download or install its own updates. With the standard installer, apt installs them; with the offline installer, your agency delivers each new version. Neither **Block automatic updates** nor the `disableAutoUpdates` key changes those updates.

Used together, the two stop the app's own check of Anthropic's update hosts for a new version. Put the key in `/etc/claude-desktop/managed-settings.json`, which uses native JSON types:

```json
{
  "bootstrapUrl": "https://<claude-for-government-host>/gateway-api/user/bootstrap",
  "disableDeploymentModeChooser": true,
  "disableAutoUpdates": true
}
```

Once the device runs Claude Desktop 4.16336.0 or later, this file also needs `"deploymentMode": "3p"`.